**Which cap applies, and who changed it?**

Administrators of a Claude apps gateway often have two questions about spend limits. The first is what cap each developer ends up with after user, group, and organization caps are resolved, and how much they have spent so far in each period; `GET /v1/organizations/spend_limits/effective` answers it. The second is which changes admins have made to caps. That history, ordered with the most recent change at the top and controlled by `limit` and `after_id`, comes from `GET /v1/organizations/spend_limits/audit`.